**Q: I thought the leads of the MCP Tasks and Events WG had final say on everything, including design. What can they really decide alone?**

Their autonomous authority is narrower than that. In the Model Context Protocol (MCP) Tasks and Events Working Group (WG), the WG Leads decide three kinds of things on their own: meeting logistics and scheduling, proposal prioritization within the WG, and triage and closure of in-scope SEPs (specification proposals). The third carries a condition, which is that the Leads must document their rationale. Technical design within the group's scope is a different decision type, and it is settled by WG consensus, not by the Leads acting autonomously.